**What fields come back for each project from the chat project usage API?**

The Get Chat Project Usage endpoint of the Claude API (`GET /v1/organizations/analytics/apps/chat/projects`, for Claude Enterprise organizations with a `read:analytics` key) returns a `data` array whose rows have the type `BetaAnalyticsProjectActivity`. Each row contains:

- `project_id`, the tagged identifier (`claude_proj_...`)
- `project_name`, the name of the project
- `message_count`, the number of messages sent in the project on the requested day
- `distinct_user_count`, how many distinct users used it
- `distinct_conversation_count`, how many distinct conversations it has, which can be null
- `created_at`, the creation timestamp, which can be null
- `created_by`, the user who created it, which can be null